A deny rule in a repository's `.claude/settings.json` can take MCP (Model Context Protocol) tools away from Claude in a Claude Code cloud session. The rule can name a single tool or the whole server, and the tools it blocks are among those missing from a count such as `3 of 13 tools available`. Removing the rule is the fix, provided that the cloud session reads that file.